Whatever structure seems visible inside a Compliance API paging value is not something to rely on, because the format is unstable and no warning precedes a break. Store the string whole and echo it exactly, as in `--data-urlencode "after_id=$LAST_ID"` for a cURL request to the Activity Feed. The rule covers both of Anthropic's Compliance API schemes, cursors (`after_id`, `before_id`) and page tokens (`page`), which are described as opaque.